A gym chain has a Bun service, a few Cloudflare Workers and a React Native phone app. Its lead developer wants Claude to write workout tips and must decide which of the three can call it.

The Anthropic TypeScript SDK supports these runtimes:

- Node.js 20 LTS or later, in versions that have not reached end of life
- Deno v1.28.0 or higher
- Bun 1.0 or later
- Cloudflare Workers
- Vercel Edge Runtime
- Nitro v2.6 or greater
- Jest 28 or greater with the `"node"` environment

React Native is not supported at this time, so the SDK stays out of the phone app. The Workers qualify, and the Bun service qualifies if it runs Bun 1.0 or later. Any Jest tests that use the SDK need the `"node"` environment, because `"jsdom"` is also unsupported at this time.